**Rolling out async tools while conversations are in flight**

We ship async tools next week behind a flag. Long-lived Claude Messages API conversations already exist without the wait tool. What happens if the flag adds it to them?

**Answer:** Adding the entry midway changes `tools`. That invalidates the prompt cache for those conversations and can affect earlier thinking blocks. The wait tool (`wait_20261101`), which Claude calls to wait for a slow result, belongs in `tools` on a conversation's first request and on every later request that sends `tools`.

Evaluating the flag once, when a conversation starts, avoids the change: new conversations get the entry from the beginning and keep it. Conversations without the entry can't use running results, because those require it. Confirm as well that the model is Claude Opus 4.8 or newer.